On Amazon Bedrock (bedrock-runtime), the model list for mid-conversation system messages (system instructions appended to `messages` with `role` `"system"`) breaks down by family as follows:

- Fable: Claude Fable 5.2, Claude Fable 5.1, Claude Fable 5
- Mythos: Claude Mythos 5.2, Claude Mythos 5.1
- Opus: Claude Opus 5.6, Claude Opus 5.5, Claude Opus 5, Claude Opus 4.8
- Sonnet: Claude Sonnet 5.6, Claude Sonnet 5.5
- Haiku: Claude Haiku 5.5

That makes twelve models. Each one supports the Messages API feature through InvokeModel, and none through Converse.